"How can Claude follow a plan that looks like random characters?" asked the developer of a stage-lighting cue planner after reading a saved conversation.

The planner uses Claude's advisor tool (beta, header `advisor-tool-2026-03-01`) with `claude-sonnet-5` as the executor that writes cues and `claude-opus-5-6` as the advisor that guides it. That advisor returns the encrypted variant:

```json
{
  "type": "advisor_tool_result",
  "tool_use_id": "srvtoolu_abc123",
  "content": {
    "type": "advisor_redacted_result",
    "encrypted_content": "EqQBCkYIBRgCIiQ5ZjE0N2M2OC0yYWIxLTRkZTktYjA3ZC1hZTUyMzkxYjhkMmU..."
  }
}
```

The application has nothing to decode. It sends the block back unchanged as part of the assistant content. On the next Messages API request, the server decrypts the advice and renders it into the executor's prompt.

No special path is needed for encrypted advice. An advisor such as `claude-opus-4-8` returns plaintext `advisor_result` blocks, and those make the same verbatim round trip as the encrypted ones.